**A run thread stuck behind an idle that hasn't come**

Picture a dynamic workflow run in Claude Managed Agents (beta) where one thread calls a custom tool and the others keep working. A client that responds only after `session.status_idle` with `requires_action` leaves that thread waiting, because the busy threads hold the session at `running` and no idle is sent in the meantime. The fix is to trigger the handler from the call itself, at the moment it shows up. That means listening for `agent.custom_tool_use`, `agent.tool_use` and `agent.mcp_tool_use`.